**Letting an unattended `claude -p` worker receive messages despite project settings**

Suppose a repository's `.claude/settings.json` holds or refuses cross-session messages, but one non-interactive Claude Code worker needs to receive them with nobody watching. A value supplied to that worker at launch can override the project file. Two sources remain stronger, so a `hold` or `refuse` placed in `.claude/settings.local.json` or in managed settings still blocks delivery. The way to do it is to put the following in the worker's `--settings` value, which sets `crossSessionInbound` to `accept`:

```json
{
  "crossSessionInbound": "accept"
}
```